# Migration runbook: from Amazon Bedrock to an agent on Claude Platform on AWS

A retrieval service currently calls Claude's Messages API on Amazon Bedrock and sends its passages as `search_result` blocks, the content type that carries a source, a title and text from your own documents. The team now wants Managed Agents to run the workflow. These steps cover what changes.

**1. Move platforms first.** Amazon Bedrock and Amazon Bedrock (bedrock-runtime) list search results for the Messages API only. Claude Platform on AWS is the AWS option that supports them in both the Messages API and Managed Agents.

**2. Note the alternatives outside AWS.** Managed Agents with search results is available, for all models, in exactly three listed places: the Claude API, Claude Platform on AWS and Claude Models on Google Cloud (Anthropic managed).

**3. Remove passages from user turns.** If the old service placed pre-fetched passages directly in the user message, that pattern doesn't carry over. A `user.message` event in Managed Agents can't hold a `search_result` block, and tool results are the only entry point.

**4. Return passages from a tool.** Wrap retrieval in a custom tool and deliver its output in a tool result, such as a `user.custom_tool_result` event.

**5. Add `citations` to every block.** Managed Agents requires the field on each `search_result`, with `enabled` set to `true`:

```json
{
  "type": "search_result",
  "source": "https://docs.company.com/returns",
  "title": "Returns Policy",
  "content": [{ "type": "text", "text": "Items can be returned within 30 days." }],
  "citations": { "enabled": true }
}
```

**6. Review the interface.** The agent's replies arrive as `agent.message` events, which don't include citations even with this setting, so any screen that rendered citations from Messages API responses needs a new plan.